An advertiser who uses Google Ads, Meta Ads and TikTok Ads might otherwise set up three separate MCPs in Claude, one per platform. A plugin in the Claude marketplace is presented in its listing as a replacement for that arrangement: one ads MCP standing in for all three. That plugin is Ads by Markifact, from the developer Markifact.